A developer who alters how Claude Code starts on their machine can reach the Anthropic API under a different login, and those sessions skip the organization's Enterprise Admin Console settings. This works because the check of the sign-in keys takes place on that same computer. The available limit depends on what developers need. Teams that require direct Anthropic API access have to rely on controls outside Claude Code. Teams that don't can omit `"anthropic"` from `allowedProviders` in the computer's managed settings.